Telling whether an Office app crashed or hung during a Claude for M365 request requires looking at events logged by the app's process around the reported time. The process names to watch for are `EXCEL.EXE`, `POWERPNT.EXE`, `WINWORD.EXE`, and `OUTLOOK.EXE`. On Windows, the only platform that has this record, those entries are in the Application log, reached by opening Event Viewer and selecting Windows Logs, then Application.